# Issuers and acceptors of ID-JAGs in MCP Enterprise-Managed Authorization

The Enterprise-Managed Authorization extension of the Model Context Protocol (MCP) involves two products besides the MCP client. The enterprise identity provider (IdP) issues an Identity Assertion JWT Authorization Grant (ID-JAG). The MCP server's authorization server accepts that grant and returns an access token. A single product can play both parts.

Six products have documented support for issuing as well as accepting: Athenz, Descope, Janssen Project, Okta, Ping Identity and ThunderID. Six others are documented only as acceptors: Auth0, AuthPlane, Keycloak, Scalekit, Stytch and WorkOS AuthKit. This inventory is not comprehensive. It records documented support only, so a product or role that goes unlisted may still be supported.

Three dual-role products, each labeled Available in both roles (a production release with no pre-release label), show what dual support looks like:

- **Athenz** is open source. Its ZTS component hands out ID-JAGs through token exchange and takes them in through the JWT bearer grant.
- **Ping Identity** covers both roles in PingFederate 13.1 and later. Issuing happens through token exchange on an SP connection, while accepting happens on an OAuth assertion grant IdP connection.
- **ThunderID**, an open-source IAM project of LF Decentralized Trust, supports both roles from version 1.0 onward and ships a guide dedicated to Enterprise-Managed Authorization that treats each of them.

A further place to look is the Cross-App Access directory at oauth.net (`https://oauth.net/cross-app-access/`). It is a community list, and its coverage extends to requesting applications.